Weekly project calls at a construction firm are held in English, and the analyst building a notes tool wants the written record of speech to stay in English without switching languages on its own. The Zoom plugin, built by a partner and kept in Anthropic's knowledge-work-plugins repository, shows how in the `transcript` block of its example complete RTMS `mediaParams` object:

```javascript
transcript: {
  content_type: 5,  // TEXT
  src_language: 9,  // English
  enable_lid: false
}
```

Content type 5 is TEXT, and `src_language: 9` is the language ID for English. The `enable_lid` setting toggles Language Identification, which is enabled by default. Combining `src_language` with `enable_lid: false` forces a fixed language, here English, in place of automatic identification. A team that wants automatic language switching leaves `enable_lid` enabled.